Computing financial ratios and explaining them are split between two Python files in one of Anthropic's cookbook skills for Claude. Interpretation and benchmarking come from `interpret_ratios.py`, while every financial ratio is computed by the main calculation engine, `calculate_ratios.py`. The pair belongs to analyzing-financial-statements, the custom skill titled "Financial Ratio Calculator Skill" in the claude-cookbooks GitHub repository.